A real-estate listings site generates property descriptions through the Claude API. Its developer is creating a new key to take over from an old one that was linked to no account, and the Claude Console asks how widely the new key should reach.

The old key is a legacy workspace key, which works in the workspace it was created in. A personal or service account key that replaces it can be scoped to one workspace or to the organization. Scope it to the old key's workspace unless the integration needs more than one workspace.

The description generator uses a single workspace, so that scope fits, and its requests can leave out the `anthropic-workspace-id` header. Had it needed several workspaces, a key scoped to the organization would apply, and each Claude API request would have to name a workspace in that header.